**Q: Full list of frontmatter fields for a Claude Code `SKILL.md`? And do command files take the same ones?**

The YAML frontmatter at the top of `skills/<name>/SKILL.md` accepts 20 fields: `name`, `description`, `when_to_use`, `argument-hint`, `arguments`, `disable-model-invocation`, `user-invocable`, `allowed-tools`, `disallowed-tools`, `model`, `effort`, `context`, `agent`, `background`, `hooks`, `paths`, `shell`, `metadata`, `license`, and `compatibility`. Watch the spelling: `when_to_use` has underscores, while the other multi-word fields use hyphens.

Command files, the single-file prompts in `commands/*.md`, accept the same list minus two fields, `name` and `paths`. Keep that in mind when you copy frontmatter from a skill into a command file.